**Comparison: brand files and the Jasper plugin for Claude**

The Claude Marketplace listing for the Jasper plugin draws a contrast between two ways of getting a company's brand into Claude.

**Files.** One approach relies on PDFs or on skill.md files, which the listing calls "isolated." The listing names these as the things that Jasper is meant to be used instead of.

**The plugin.** With the other approach, the listing claims, Jasper itself brings a company's brand, knowledge and guardrails into Claude. The stated outcome is that "every output is on-brand and grounded in your business." This is the listing's claim about its own plugin.

On the plugin side of the comparison, the listing gives a concrete inventory of 12 tools. In the order listed, the first eight are:

1. `generate-content`
2. `get-jasper-agents`
3. `get-jasper-audiences`
4. `get-jasper-brand-voices`
5. `get-jasper-style-guides`
6. `run-jasper-agent`
7. `search-knowledge-base`
8. `upload-attachment`

The remaining four all concern GEO, one of the two purposes for which the listing says Jasper supplies agents (multi-language translation is the other):

9. `get-jasper-geo-analyses`
10. `get-jasper-geo-run`
11. `get-jasper-geo-recommendations`
12. `get-jasper-geo-trends`

A team weighing the two approaches is therefore comparing PDFs or separate skill.md files with a plugin whose tool names cover content generation, agents, audiences, brand voices, style guides, knowledge base search, attachment upload and GEO.